**Q: I script plugin setup with the Claude Code CLI. How can my script tell that a failure came from an unreadable install record without matching on prose?**

Pass `--json` and check the failure code. On `claude plugin install`, `claude plugin uninstall`, and `claude plugin update`, when `installed_plugins.json` holds a record that this Claude Code version can't read, the result line carries `failureCode: "install_records_unreadable"`. It also includes a `message` with the same text you'd see without `--json`, such as `installed_plugins.json holds a record under "<id>" that this version of Claude Code cannot read`.

```shell
claude plugin update <name>@<marketplace> --json
```

Branch on `install_records_unreadable` and log the `message`. Another, possibly newer, Claude Code version most likely wrote the record, so `claude update` is the first remedy.